**Deploying new tool wording while conversations are open**

A release that updates one tool's description can invalidate all the earlier reasoning in a running Claude Fable 5.1 conversation, even though the tool keeps its name and its `input_schema`. Each `thinking` block produced under the old wording is affected once the new wording is sent. The reason is that the Claude API compares tools by full definition, description included, as part of the preserved-thinking prefix check, its test that the conversation before a block is unchanged.